**Where in the console do I start if I want to enable data sharing for Claude Opus 5.6? We may end up with a private offer, in case that matters.**

Start in Model Garden. For Claude Models on Google Cloud (Google managed), the first step is consenting to the Advanced AI Safety Addendum for your project. Next, open the Claude Opus 5.6 model card, click **Enable**, answer the questions, and accept the terms.

A private offer changes that second step. You accept the offer in Cloud Marketplace instead, then call the `enableModel` API to enable the model's location.

These steps don't finish the job, since a `setPublisherModelConfig` request for each location you use is still needed afterward. Keep in mind that data sharing gives Anthropic access to your Claude Opus 5.6 prompts and responses.